**Q: The Zoom scope described as "Edit agent routing profile." is for agent profiles only, so consumer routing profiles must have their own write scope. Have I got that right?**

No. The description mentions only agents, but `contact_center_routing_profile:write:admin` covers both kinds of routing profile in Zoom Contact Center. The classic OAuth scopes reference in the Zoom plugin's oauth skill (anthropics/knowledge-work-plugins) associates six APIs with it.

For agents, they are Create an agent routing profile, Update an agent routing profile's details and Delete an agent routing profile. For consumers, they are Create a consumer routing profile, Update a consumer routing profile's details and Delete a consumer routing profile.